Kenji looks after a customer support bot and is writing a log line that records why a request missed the cache. He has three reasons handled already, for a changed model, system and tools, and asks whether that is all of them.

It is half. In the Claude beta Messages API, the reason for a cache miss is modeled by `BetaCacheMissReason`, a union type, meaning that a value is one of several listed types. The union has six members. Three of them are `BetaCacheMissModelChanged`, `BetaCacheMissSystemChanged` and `BetaCacheMissToolsChanged`, and the definition continues with "or 3 more":

```
BetaCacheMissReason = BetaCacheMissModelChanged or BetaCacheMissSystemChanged or BetaCacheMissToolsChanged or 3 more
```

Kenji's logging therefore has to allow for three further types beyond the ones he has covered.